`drain=True` and `block_ms=None` are the two Python work poller settings that suit a webhook-triggered pass over a Claude Managed Agents self-hosted sandbox queue. With `drain=True`, the poller stops once the queue is empty. With `block_ms=None`, polling is non-blocking; the parameter otherwise takes a value from 1 to 999. Both are arguments of `client.beta.environments.work.poller()`.

```python
async for work in client.beta.environments.work.poller(
    environment_id=environment_id,
    environment_key=environment_key,
    block_ms=None,
    reclaim_older_than_ms=2000,
    drain=True,
    auto_stop=False,
):
    ...
```